# Lab exercise: observe one Managed Agents session from three places

**Setting:** self-hosted Claude Managed Agents on the Docker Compose development stack, an agent on `claude-opus-5-6` with the built-in tools, and a session whose ID is in `SESSION_ID`.

**Goal:** show where a tool call executes, and see that a session outlives your connection to it.

**View 1: the chat.** In the terminal that you keep for the `ant` CLI, open the session's chat view:

```bash
ant beta:sessions connect "$SESSION_ID"
```

Send this message:

```text
Run `hostname` with the bash tool and tell me the output.
```

Record the answer. It begins with `cma-sandbox-`, the name of the sandbox container that executed the command, which shows that the tool did not run on your own machine.

**View 2: Docker.** Keep the chat open, switch to the `docker compose` terminal, and run:

```bash
docker ps --filter label=cma-server.sandbox
```

Match the listed container with the hostname that you recorded. An empty list is possible, because a container exits roughly one minute after a turn finishes and the session's following message starts a fresh one. In that case, request `hostname` again and rerun the listing during the reply.

**View 3: the console (optional).** This view requires the stack to be running with the release's mock sign-in provider. Anyone who reaches that provider receives an administrator's token, including the sandbox containers on Docker Desktop and, under some Docker Engine releases before 28.3.3, machines on your network. Use throwaway data only.

Press Ctrl+C to leave the chat, which does not stop the session. In a browser on the same machine, visit `http://127.0.0.1:8400/`, click **Continue with SSO**, and choose **alice**, the demo administrator. Select **Sessions** in the sidebar and open your session. Send a message from that page and watch it update while the agent works.